Lena, Extuitive's plugin in the Claude marketplace, lets a user bulk-upload ad creative and build campaigns from their AI agent. It works with paid social on Meta, which covers Facebook and Instagram. The listing attaches one condition to the ads that result: "Every ad lands paused, ready to review." A new ad therefore arrives in a paused state, where it can be checked before it runs.